On Managed Agents the platform loads an agent's skills by itself, so a tool for loading them is unnecessary. Presentation tools have a different owner as well: in the `anthropics/commerce-agents` shopping agent they are custom tools in the manifest, and the host application executes them. For these two reasons neither `load_skill` nor any presentation tool appears in storefront-mcp-server, the MCP server that the hosted shopping agent calls.